**A slow turn after entering or leaving plan mode**

When a Claude Code turn is slow and uncached right after you move into or out of plan mode, check whether the model setting is `opusplan`. Under that setting the transition can amount to a model switch, which invalidates the prompt cache. Toggling between Manual and accept edits is different, since moving between those two permission modes keeps the cache.